### `headersHelper` and authentication retries

`headersHelper`, a helper that can supply the `Authorization` header for a Model Context Protocol (MCP) server, creates an exception to Claude Code's retry rules. Ordinarily, a first connection that fails with an authentication or not-found error isn't retried, because resolving it requires a configuration change. When a `headersHelper` is the server's only source of the `Authorization` header, Claude Code retries an authentication error anyway. It re-runs the helper on each attempt and can pick up a fresh credential.